**The same chart loads a library in one place and not another**

A developer piloting Claude on her own machine, set up with nothing but a local configuration file, is puzzled. A chart drawn in her coding session pulls in an outside library, while a similar chart in a chat can't.

Both results are correct for Claude Desktop on third-party (3P) 20.3155.0 or later when there is no `allowedEgressHosts` list. Drawings in tasks and chats then reach no site. In a Code session on a device whose only configuration is the local configuration file, a drawing can reach all six public sites: `cdnjs.cloudflare.com`, `cdn.jsdelivr.net`, `unpkg.com`, `esm.sh`, `fonts.googleapis.com`, and `fonts.gstatic.com`. The perimeter firewall must allow them too.

To give chats access, she allows the sites with `allowedEgressHosts` entries that aren't objects. To cut access everywhere, she sets `disableNonessentialServices` to `true`; drawings still work but reach no site.